**The website past, present, and future, according to Netomi's Justin Wexler**

Justin Wexler is President of Netomi, whose Agentic Digital Experience (ADX) product adapts a brand's site to each customer while they browse. His account of the web falls into four stages.

**The last thirty years.** The internet has been organized around pages, menus, and journeys that someone designed in advance. Wexler questions the premise: "Why should every customer have to navigate the same experience?"

**Today's typical team.** Much of a digital team's time goes to designing pages, mapping customer journeys, and optimizing individual conversion points. How customers should experience the brand is decided long before they arrive.

**Once the experience can reason.** Wexler says the role shifts toward defining what the brand stands for, what it wants to achieve, and which trade-offs it is willing to make. One such trade-off concerns sales. A sale is sometimes bad for the brand, he argues, because a customer who returns the product and calls support might swear off the brand entirely, even though the brand won the moment. Teams can now direct how the enterprise's collective judgment shapes millions of individual customer relationships, he says, and customer lifetime value is the main objective.

**A few years from now (a prediction).** Wexler thinks the very idea of a website is going to change into something closer to stepping into a video game. This digital world would respond to the customer's actions, remember what has happened, and keep evolving. He calls it the agentic web and describes it this way: "Every customer has a unique experience, but they're all interacting with the same brand, grounded in its knowledge, values, and policies."